An Army veteran named Marcus is juggling several problems in the same month. He needs someone to watch his toddler during the day, his older son needs special education support at school, and Marcus himself wants training for a new line of work. Each problem seems to lead to a different office, and he does not know which call to make first.

The Military and Veteran Family Assistant connector for Claude covers all three. Its topics include child care, schools and special education, jobs and training, food, kids' programs and more, drawn from a reviewed list of programs for military and veteran families. For someone in Marcus's position, the useful part is direction: the connector points users to where to start and how to reach each program. He can describe each need to Claude and come away with a starting point and a way to make contact.